A single compliance review can now cover Cowork, Claude Code and the work people do with Claude in the browser, according to Anthropic. The browser portion became possible through a beta for Claude Enterprise organizations, announced on September 18, 2026. What makes it work is the Compliance API's support for Claude in Chrome transcripts, delivered through its local session endpoints.